**Design note: one issuer, several rules for Google Cloud access to the Claude API**

*Context.* Two workloads will call the Claude API through Workload Identity Federation (WIF), which exchanges Google-signed identity tokens for Claude API access tokens. One runs on Cloud Run and the other on GKE with Workload Identity, each with its own Google service account.

*Issuer.* A federation issuer tells Anthropic who signs the tokens. We register exactly one, since `https://accounts.google.com` covers Cloud Run, GCE, Cloud Functions, App Engine, and GKE with Workload Identity. Discovery mode applies because Google's OIDC discovery document is public.

```json
{
  "name": "gcp",
  "issuer_url": "https://accounts.google.com",
  "jwks": { "type": "discovery" }
}
```

*Rules.* Workloads are distinguished by federation rules, which map matching tokens to an Anthropic service account. The rule for the Cloud Run worker is:

```json
{
  "name": "gcp-inference-worker",
  "issuer_id": "fdis_...",
  "match": {
    "audience": "https://api.anthropic.com",
    "claims": {
      "sub": "104892101234567890123",
      "email": "inference-worker@my-project.iam.gserviceaccount.com"
    }
  },
  "target": {
    "type": "service_account",
    "service_account_id": "svac_..."
  },
  "workspace_id": "wrkspc_...",
  "oauth_scope": "workspace:developer",
  "token_lifetime_seconds": 600
}
```

The GKE workload gets a second rule under the same `issuer_id`, with its own `sub` and `email`. Each `sub` value is the Google service account's numeric unique ID, printed by this command with the relevant email substituted:

```bash
gcloud iam service-accounts describe inference-worker@my-project.iam.gserviceaccount.com --format='value(uniqueId)'
```

*Provisioning.* There are two ways to create these resources. In the Claude Console, the Workload identity page (`platform.claude.com/keys/workload-identity`) offers **Connect workload**, and its **Google Cloud** tile starts a wizard that handles issuer, service account and rule. The Admin API accepts the same values.